One availability entry for thinking titles covers six platforms and reads Messages API, beta, "All models". The platforms are Microsoft Foundry, Claude Models on Google Cloud (Google managed), Claude Models on Google Cloud (Anthropic managed), Claude Platform on AWS, Amazon Bedrock and the Claude API. Thinking titles are short lines reporting Claude's current task as it reasons, enabled by the `thinking-display-titles-2026-12-01` beta header. Amazon Bedrock's `bedrock-runtime` endpoint is not part of this group and has its own model list.